**Q: The environment check in the nextflow-development skill is complaining about Docker: permission denied. What do I do?**

Add your user to the `docker` group and then log in again. The `nextflow-development` skill, which belongs to the Bio-Research plugin in Anthropic's knowledge-work-plugins repository, gives this command for a permission-denied error, followed by a re-login:

```bash
sudo usermod -aG docker $USER
```

The skill lists fixes for two other Docker problems that the check before an nf-core run can reveal. If Docker is not installed at all, install it from https://docs.docker.com/get-docker/. If the Docker daemon is not running, start it:

```bash
sudo systemctl start docker
```